**Q: How do I pull just the plan out of a Claude Agent SDK agent's text when it's wrapped in plan tags, without matching an empty one?**

Use a regular expression plus a length check. The Claude Cookbook's chief of staff agent uses this Python helper on output from plan mode (`permission_mode="plan"`, where the agent plans without acting):

```python
import re

def extract_plan_from_xml(text: str | None, min_length: int = 200) -> str | None:
    if not text:
        return None
    match = re.search(r"<plan>(.*?)</plan>", text, re.DOTALL)
    if match:
        extracted = match.group(1).strip()
        if len(extracted) > min_length:
            return extracted
    return None
```

The helper accepts the stripped content only when it's longer than `min_length`, which defaults to 200 characters, and this prevents empty matches. It returns `None` when the tags are missing or the content is too short.